**Narrow searches for document agents**

After an upgrade from Claude Opus 5.5, a document assistant might pull in more material than a question calls for. Claude Opus 5.6 can do this on some tasks involving search or document tools. The remedy asks for narrow lookups first and wider ones only after a miss. Coding agents should go without it; for other work, this research-focusing text goes first in the system prompt:

```text
Keep each tool output small. Use narrow search terms and print only the few lines or the one section you need. Widen only if the first look misses. The reader sees only your final answer, not your research, so anything you found and left out is lost to them.
```